**If my agent runs on a cheaper model, I assume advisor calls are charged at that model's price too?**

No, the advisor model's rates apply. In Claude Managed Agents (beta), an advisor is a model that the primary thread consults mid-turn, and every consultation is billed according to the model you chose for that role. For an agent on `claude-sonnet-5` with `claude-opus-5-6` as its advisor, consultations are charged at `claude-opus-5-6` rates. You can find the tokens in two places: the usage of the advisor thread itself, and the usage totals for the whole session. A session budget counts them as well, valued at the advisor model's list price, so allow for consultations when you pick the budget amount.